`/scim2/Users/{userId}` is the Zoom SCIM2 API path for a single user, where `{userId}` is the placeholder for the user's ID. According to the Zoom Plugin's SCIM2 reference in Anthropic's knowledge-work-plugins repository, it supports four HTTP methods. GET gets the user, PUT updates, PATCH deactivates and DELETE deletes. Each row ends with the operation ID that identifies the operation:

```
GET     /scim2/Users/{userId}   Get a user          userSCIM2Get
PUT     /scim2/Users/{userId}   Update a user       userSCIM2Update
PATCH   /scim2/Users/{userId}   Deactivate a user   userADSCIM2Deactivate
DELETE  /scim2/Users/{userId}   Delete a user       userSCIM2Delete
```